**Pricing an all-frontier what-if for an agent team**

How much did cheaper workers save compared with billing the same tokens at the orchestrator's rates? The Managed Agents beta API has no field for that hypothetical. The Claude Cookbook orchestrator-pattern notebook answers it in Python by keeping the pricing page's per-MTok input, output and cache-read rates and re-pricing each thread's `usage` with its own helper, `counterfactual_cost(u, model)`:

```python
frontier_team_cost = sum(counterfactual_cost(t.usage, ORCHESTRATOR_MODEL) for t in split_threads)
```

The hand-kept table serves that one estimate only; actual costs still come from the server-computed `usage.list_cost`.